`client.beta().organization().users().list(params)` is the Java SDK call that lists an Anthropic organization's members through the Claude Admin API. Its `params` argument is made with a builder, and the builders come from `com.anthropic.models.beta.organization.*`. Adding `.autoPager()` to the call lets an enhanced `for` loop run across all pages:

```java
var params = UserListParams.builder().limit(10).build();
for (var user : client.beta().organization().users().list(params).autoPager()) { /* ... */ }
```